The editor of a small newsletter for programmers was compiling a spring 2026 events calendar. He needed to know whether Anthropic's gathering for developers would be held in one place or several, and when the news had been made public.

Anthropic answered both points on March 18, 2026. On that date it announced that Code with Claude, its developer conference, would expand to three cities that spring: San Francisco, London and Tokyo. His calendar therefore needed three entries, one for each city. The announcement was titled "Code with Claude comes to San Francisco, London, and Tokyo," and it promised technical sessions, live demos of new capabilities, and office hours with Anthropic engineers. For an accurate listing, he could cite March 18, 2026 as the announcement date, name all three cities, and tell readers they could watch live or apply to attend.